OAuth scopes, the permissions requested when a user authorizes a service, are determined by the Model Context Protocol (MCP) server that a Claude Code plugin connects to. Users see the required scopes during the consent flow. The plugin-dev toolkit's mcp-integration authentication reference advises authors to document those scopes in the plugin's README, and gives this example:

```markdown
## Authentication

This plugin requires the following Asana permissions:
- Read tasks and projects
- Create and update tasks
- Access workspace data
```